Sewing patterns at an online craft shop are authored as Word files, with cutting layouts embedded as pictures between the steps. The shop's help assistant strips each file down to text, so Claude never receives the layouts that customers ask about. Plain-text conversion is the usual advice for .docx, a format that the Claude `document` content block doesn't support. A .docx file containing images calls for conversion to PDF first.

Claude's PDF support provides built-in image parsing, and it also allows citations from the PDF document. After converting a pattern, the developer can upload it through the Files API as `application/pdf` and reference it in a Messages API request on a model that supports PDFs:

```json
{
  "type": "document",
  "source": {
    "type": "file",
    "file_id": "file_011CNha8iCJcU1wXNR6q4V8w"
  },
  "citations": { "enabled": true }
}
```

The optional `citations` field turns citations on for that document.